**Q: My understanding is that the Claude Sales plugin is read-only, so it analyzes things but can't touch my CRM or inbox. Is that right?**

No, it can take actions as well. The Claude marketplace listing says the Sales plugin "updates records, drafts or sends email, posts to chat and books meetings when you ask." That covers four kinds of action: changing records, writing or sending email, posting messages in chat, and scheduling meetings. The condition attached to all four is your request, since the plugin does these things when you ask for them. With email, both outcomes are available, a draft or a sent message.